Matillion's testing framework for Maia, its Claude-powered AI assistant for data pipelines, used three LLMs in concert. One ran Maia, a second played the role of tester, and a third acted as judge to verify outcomes. According to Anthropic's case study, the framework let Matillion measure performance tangibly by tracking time taken, tool selection accuracy and token consumption across scenario sets.